**`session.error` carries what session creation doesn't report**

`session.error` is where Claude Managed Agents describes an MCP (Model Context Protocol) authentication failure caused by an invalid vault credential. The request that creates the session does not fail in that situation: even when a credential in the attached vault is invalid for a server the agent declares, creation succeeds. An application that wants to know whether its MCP credentials work should watch for this event and not rely on the creation result.